**New to plugins here. A coworker said that after installing one I'd pick options on a details screen and then run `/reload-plugins`. I typed the install command and neither happened. Did it work?**

Most likely it did, and your coworker is describing older behavior. Claude Code 2.1.339 (December 7, 2026) changed the typed command:

```
/plugin install <name>@<marketplace>
```

It began installing immediately at user scope, without opening the details screen. The same release also changed sessions that are already open: they started loading newly installed plugins by themselves, with no question to answer and no wait for `/reload-plugins`. On that version or later, typing the command is enough to install the plugin and have your open session pick it up.